Teachers trying Noor's gradebook chart in Claude on their phones squint at the small card and never discover that a larger view exists. One who did hear about it worried that opening it would lose her place in a long chat.

The chart is an MCP App, an interactive interface shown in the conversation. On mobile, an inline card expands to fullscreen with a smooth transition, and closing fullscreen returns the user to the conversation at the same scroll position, so the teacher keeps her place.

Discoverability is Noor's job. Her app should provide a clear visual affordance for expansion, meaning a visible cue that the card can grow. A fullscreen button or tap-to-expand both serve. The app asks Claude for the switch with `ui/request-display-mode`.